# Coordinators and specialists in Claude Managed Agents

Claude Managed Agents (beta) supports a multi-agent pattern in which one agent, the coordinator, hands pieces of a job to other agents, called specialists or subagents. An agent becomes a coordinator when it is created with a `multiagent` field whose `type` is `"coordinator"`. The field's `agents` list is the roster, and it holds the IDs of specialists that were created earlier.

```python
import anthropic

client = anthropic.Anthropic()
BETAS = ["managed-agents-2026-04-01"]

coordinator = client.beta.agents.create(
    name="Proposal Writer",
    model="claude-opus-5",
    system="You assemble tailored sales proposals. ...",
    tools=[{"type": "agent_toolset_20260401"}],
    multiagent={
        "type": "coordinator",
        "agents": [prospect_researcher, case_study_picker, pricing_modeler],
    },
    betas=BETAS,
)
```

In this Python SDK code, the three roster variables are the `id` values returned by three earlier `client.beta.agents.create` calls. A specialist is a complete agent: it carries a model, a system prompt and a toolset that belong to it alone. One consequence is that a team need not share a model, since the tier can be chosen role by role.

At run time every subagent works in a separate context and can use only the tools that it was given. It delivers its result to the coordinator through `send_to_parent`.

The coordinator's system prompt can describe the hand-offs: which subagent to contact by name, what to send it, and where the finished file goes, for instance `/mnt/session/outputs/proposal.md`. The Claude Cookbook's sales-proposal example (May 3, 2026), which defaults to `claude-opus-5`, shows the resulting order. Its coordinator launches the researcher and the pricing modeler side by side. The case-study picker waits for the researcher's report, because it scores relevance against the priorities that the researcher finds.